Two Ruby services at a car-wash franchise both need Claude to reason before answering. The pricing service uses Claude Opus 4.8; the staffing service still uses a Claude model from before Opus 4.6 and Sonnet 4.6. A developer hopes to copy one setting into both.

The setting depends on the model. Fable / Mythos 5/5.1/5.2, Opus 4.6+ and Sonnet 4.6+ use adaptive thinking, so the pricing service passes this to `client.messages.create` in the Anthropic Ruby SDK:

```ruby
thinking: { type: "adaptive" }
```

Older models take a fixed token budget instead. It must be at least 1024 and below `max_tokens`, so with `max_tokens: 16000` the staffing service could send:

```ruby
thinking: { type: "enabled", budget_tokens: 4000 }
```

The second form can't be reused for pricing: Claude Opus 4.8 returns a 400 if `budget_tokens` is sent.